**Vision and its four media types**

Vision, in the Claude Messages API, is the capability that lets a request hold images alongside text. A media type is the label that identifies an image's file format, and vision supports four of them:

| Format | Media type |
| --- | --- |
| JPEG | `image/jpeg` |
| PNG | `image/png` |
| GIF | `image/gif` |
| WebP | `image/webp` |

In a base64 image block, the label goes in the `media_type` field; Anthropic's Python example uses `image/jpeg` for a .jpg file.